Calls for agents, environments, sessions, and vaults in Claude Managed Agents (beta) carry the required beta header without manual setup when they go through the Anthropic SDK. The automatic handling applies to all methods under the following namespaces:

```text
client.beta.agents.*
client.beta.environments.*
client.beta.sessions.*
client.beta.vaults.*
```

The value that Managed Agents needs, and that the SDK supplies on these calls, is `managed-agents-2026-04-01`.